**Which models had fast mode after Claude Code 2.1.219**

Two models were covered by the `/fast` command once Claude Code 2.1.219 shipped: Opus 5 and Opus 4.8. Opus 4.7 lost fast mode in that release. For the newer of the two, fast mode was priced at $10/$50 per Mtok (million tokens), and the context was 1M. Developers moving off Opus 4.8 got a migration path in the claude-api skill, whose default model changed as well. The model behind these changes, introduced in 2.1.219 as the new default Opus, was Claude Opus 5 (`claude-opus-5`).